**Worked example: following one answer across two streamed requests**

Suppose an app streams a long database tutorial from `claude-sonnet-5-6` on the Claude API, with Resumable Messages enabled. The feature is in beta, under the header `resumption-2026-10-08`. A *turn* is the assistant's whole reply, and with this feature it can take more than one request to finish.

The first stream reaches `max_tokens` in the middle of a word and closes like this:

```sse
event: content_block_stop
data: {"type": "content_block_stop", "index": 1, "incomplete": true}

event: message_delta
data: {"type": "message_delta", "delta": {"stop_reason": "max_tokens", "stop_sequence": null, "stop_details": {"type": "max_tokens", "resumption": {"type": "available", "token": "Er0BCkYIBxgC..."}}}, "usage": {"output_tokens": 32768}}
```

The `available` type means the turn is paused and can be resumed. The app saves the token from `message_delta`, leaves the incomplete block out of `content`, and sends a second request that resumes the turn. The new stream starts again at `index` 0 and sends the unfinished block from its start. Deltas that the paused response already returned carry `"replayed": true`, so the display can skip what it already showed.

Before that second request goes out, three documented limits matter. The token has a lifetime, which affects how long the app can wait. The token has a size, which affects where the app stores it. There are also rules on which request fields can change.

Now change one detail: the same `max_tokens` stop arrives with a `resumption` type of `unavailable`. There is no token to save in that case. A response that stops at `max_tokens`, `server_timeout`, or `pause_turn` can come back this way, and the turn isn't necessarily lost, because Resumable Messages documents how to continue a turn that has no token. The app needs a separate branch for it.